To shrink its payloads, a pottery-studio kiln scheduler on Claude Fable 5.2 deletes the longest thinking block from the middle of each conversation. It never edits a word of text, yet requests come back with 400 errors. The cause is the prefix check that the Claude API applies to thinking blocks returned to models with preserved thinking, and it can fail in two ways.

The first is an edit: `system`, `tools`, or an earlier message is different from what it was when Claude produced the block. The second is a gap or a shuffle: a thinking block sitting between other thinking blocks was left out or moved. The scheduler triggers the second. By default Claude Fable 5.2 answers a failed check with a 400 error. Sending each assistant turn back exactly as returned, in its original position, removes the gap.